Paying AWS Marketplace invoices over time can earn an organization on Claude Platform on AWS more capacity without any request. As the record of paid invoices grows, the organization can be moved up automatically to a step that has both higher rate limits and a higher monthly spend cap. These fixed steps, each pairing rate limits with a cap, are the usage tiers.